**Q: Our Claude Compliance API export has the same work twice, once as a chat and once as a `cowork_remote` session. Safe to dedupe and drop the chat?**

Keep both. For Claude Enterprise organizations, a chat in the unified Claude experience, including the part that ran in the cloud, is retrieved with the chat endpoints. The remote session list also returns the sessions such a chat continues in, with `product_surface` set to `cowork_remote`, so exporting both captures most of that work twice.

Each record can hold content the other lacks. For example, user messages in the remote session omit attached files and long pasted text, and usually don't indicate that they exist. The chat lists them in `files`.